Part 0 of the cold-start interview in the law-student plugin, from Anthropic's claude-for-legal repository, consists of two quick questions asked before the interview turns to study habits: who is using the plugin, and what is connected. According to the skill, these questions "shape how the plugin works, not what it can do." Claude is told to write the answers to the plugin config under two headings:

```
## Who's using this
## Available integrations
```